A ticket-sales site with a Claude support bot has three questions: what happened in the minutes after a big concert went on sale, when traffic peaks on an ordinary day, and how the month looked overall. All three use `/v1/organizations/usage_report/messages`, the usage endpoint of the legacy Usage and Cost API for Claude Console organizations, called with an Admin API credential.

The endpoint aggregates usage into time buckets, which are fixed intervals chosen with the `bucket_width` query parameter. For the sale rush, `bucket_width=1m` suits minute-level analysis. For the shape of a normal day, `bucket_width=1h` reveals daily patterns. For the monthly summary, or a weekly one, `bucket_width=1d` fits. The developer sends three requests, each with its own width and its own `starting_at` and `ending_at` range.